# Troubleshooting MCP Enterprise-Managed Authorization

Enterprise-Managed Authorization is the Model Context Protocol (MCP) extension in which a client gets an ID-JAG (Identity Assertion JWT Authorization Grant) from the organization's identity provider (IdP) and exchanges it for an access token at the MCP Authorization Server.

**The enterprise flow never starts.** MCP extensions are opt-in, and none is active by default. Support for this one differs from client to client, so confirm in the MCP client matrix that the application implements it. The application alone is often not enough, because the extension typically also needs client-level support from the organization's IT team.

**It is unclear whether the authorization server takes ID-JAGs.** Read its metadata. A server that advertises support lists `urn:ietf:params:oauth:grant-profile:id-jag` under `authorization_grant_profiles_supported` and `urn:ietf:params:oauth:grant-type:jwt-bearer` under `grant_types_supported`.

**The request is rejected with `invalid_target`.** See whether the ID-JAG request left out `resource`, the resource identifier of the MCP Server. The parameter is optional, but each authorization server decides what its absence means. One may fall back to a default resource, and another may answer with the `invalid_target` error of RFC 8707. When `resource` is sent, the resulting access token is audience-restricted to that MCP Server.

**Calls fail with scope errors.** Tokens from an enterprise IdP can carry scope restrictions unlike those of standard MCP authorization, and a client is expected to respect them and handle the errors gracefully. If the employee's access looks wrong, inspect the ID-JAG's claims. The MCP Authorization Server maps the scope and resource information in them to permissions, using the claims to work out who the employee is and what is open to them.